`anthropic.messages.create` in the Anthropic Ruby SDK takes its arguments in three equivalent forms. The typesafe form uses objects, as in `messages: [Anthropic::MessageParam.new(role: "user", content: "Hello, Claude")]`. Plain hashes, as in `messages: [{role: "user", content: "Hello, Claude"}]`, work but are not typesafe. The third form builds a complete `Anthropic::MessageCreateParams` object and splats it into the call.

```ruby
anthropic = Anthropic::Client.new
params = Anthropic::MessageCreateParams.new(
  max_tokens: 1024,
  messages: [Anthropic::MessageParam.new(role: "user", content: "Hello, Claude")],
  model: Anthropic::Model::CLAUDE_OPUS_5_6
)
anthropic.messages.create(**params)
```